Three events end a user's approval to exchange files with a managed MCP server in Claude Desktop on 3P from version 19.56994.0 on: the user disconnects the server, the administrator deletes the server's entry, or the administrator edits the entry's `url`. Until one of them happens, the approval remains in force. An administrator who wants it to end with each session sets the key `mcpPersistentAlwaysAllowEnabled` to `false`.